**If a Claude Managed Agents session says `running`, nothing needs my approval, right? It always goes idle first.**

That assumption fails in two cases: when the agent has workflow runs open, and when the session has async tools. In either one, a tool call can be waiting for your confirmation while the status remains `running`, so `session.status_idle` is the wrong trigger.

React to the tool call events instead. Watch the stream for `agent.tool_use`, `agent.mcp_tool_use`, and `agent.custom_tool_use`, and read each event's `evaluated_permission` value. When it is `ask`, answer right then with a `user.tool_confirmation` event that carries the event ID in `tool_use_id` and a `result` of `"allow"` or `"deny"`. An allowed custom tool call still needs you to run the tool and send a `user.custom_tool_result`. This applies to the Managed Agents beta.